Claude Code, Team and Enterprise plans, and the Claude Platform API all kept access to one model that Free, Pro, and Max users saw removed from Claude's model selector, the menu for picking a model, on Oct 29, 2026. That model was Claude Haiku 4.5, which Anthropic's changelog described as "still available" in those three places as of that date.